**Why the success count of a running batch is zero**

While a batch in the Claude Message Batches API is still running, its counts of succeeded, errored, canceled and expired requests all read zero. Requests begin under `processing` and are reassigned to `succeeded`, `errored`, `canceled` or `expired` only after the whole batch finishes processing, so these numbers do not show partial progress. All five counters default to 0, and together they always add up to the batch's total number of requests. They are grouped on the `MessageBatch` object under `request_counts`.